**`claude plugin marketplace add`**

`claude plugin marketplace add` registers a new plugin marketplace with Claude Code and declares it in a settings file. A marketplace is a place you install plugins from, and this command accepts four kinds of location: a GitHub repository, a git URL, a hosted `marketplace.json`, or a local path. The form you type for `<source>` determines two things: the source type Claude Code records and the way it fetches the marketplace.

```bash
claude plugin marketplace add <source> [options]
```